An IT administrator, Kwame, keeps an inventory of every tool that the plugins in his company expose to AI agents. Working through the entry for a shared-context service, he notices one family of tools that isn't about memory or chat history and needs to record the names precisely.

The service is Meko, a data-persistence cloud platform offered as a plugin in the Claude marketplace. Five of its tools carry the datapack_ prefix:

```
datapack_create
datapack_describe
datapack_list
datapack_update
datapack_delete
```

Their names give five actions: create, describe, list, update and delete. Kwame should note one difference from the neighboring group. Meko's conversation tools include conversation_get, while the datapack tools have datapack_describe and no tool named with get. The datapack group sits beside Meko's memory tools and conversation tools in the plugin's tool list.